A freelance programmer is writing his first Model Context Protocol (MCP) server, with a flight-booking tool. His validation code already produces a helpful sentence when a date has passed, and he needs to know where in the reply that sentence belongs.

MCP proposal SEP-1303 (created 2025-08-05, status Final) answers with the Tool Execution Error, a failure reported inside the tool's result. The server replies to `tools/call` with a JSON-RPC `result` and no `error` object, places the sentence in a text content item, and sets `isError` to `true`:

```typescript
response: {
  ...
  "result": {
    "content": [
      {
        "type": "text",
        "text": "Dates must be in the future. Current date is 08/08/2025"
      }
    ],
    "isError": true
  }
}
```

An `error` object would be a Protocol Error, which the client catches before the model sees it. Protocol changes made after the SEP was finalized appear in the current specification, not in the SEP.